Claude's `find` and `grep` in Claude Code, along with Grep and Glob in the desktop app's Code tab, changed on macOS in version 2.1.333 (November 30, 2026). When a search starts from a folder above them, these tools began to skip two directories: `~/Library/Containers` and `~/Library/Group Containers`. The change was listed for macOS.